At a game studio, build engineer Ravi has GitHub auto-merge switched on so that pull requests land once their requirements pass. He is now drafting sign-off rules and plans to let Claude approve small asset-config changes with no human involved. He assumes someone will still click a button before each one lands.

That assumption is unsafe. His rules are a policy for Claude Approvals, the Claude Ship check in public beta on Team and Enterprise plans; its policy file can set how many people must approve changes to a path and where Claude can post an approving review. If a repository uses GitHub auto-merge or a merge queue with a policy that doesn't require a person's approval, a change can merge without anyone acting.

For any path where Ravi wants a human involved, the policy should require a person's approval.